**Backend of the Claude Financial Data Analyst: separate Python service?**

No. The README's backend list for the Claude Financial Data Analyst, a quickstart in Anthropic's claude-quickstarts repository, has three items, and Python isn't among them. The server side uses Next.js API Routes and the Edge Runtime, along with the Anthropic TypeScript SDK, published as `@anthropic-ai/sdk`, at version v1.x. Since the frontend is Next.js 14, the same framework appears on both sides of the stack. That SDK version is also why the project asks for Node.js 20 or later: `@anthropic-ai/sdk` v1 requires it.